A travel booking company wants to trim how many tokens Claude spends per reply, and its platform checklist has three boxes for any new API feature: model support, data retention terms and HIPAA status. The feature is the effort parameter, which trades response thoroughness against token efficiency and is set with `output_config.effort` in the Claude Messages API. For the first box, effort is offered on select models only, so the team confirms its model is one of them; Claude Opus 5.6 and Claude Haiku 5.5 both are on the Claude API. For the second, effort is eligible for zero data retention, with restrictions that apply to Covered Models. For the third, it is eligible for HIPAA readiness as well.